Noor, a freelance bookkeeper, connected her expense-tracking service to Claude from the directory months ago. The vendor has now released a fuller package that also teaches Claude its month-end routine. She hesitates, worried that having both will give Claude two copies of every action.

It won't. What she added first is the vendor's directory connector, and the new package is a plugin. A Claude plugin references a remote MCP server, the hosted server that holds the vendor's tools, by its URL. When a user has both the developer's directory connector and the developer's plugin installed, Claude sees one set of tools, because the two point at the same server.

Noor can install the plugin and keep the connector. The server continues to give Claude access to the product, and the plugin adds the skills that teach Claude the vendor's workflow.